**Troubleshooting: Claude acts as though a pending async call has already returned**

**Symptom.** An application on the Claude API uses async tools, whose results can show up long after their calls. An approval call is still running and the application has sent no result for it, but Claude calls the payment or deploy tool as if the approval had come through.

**Possible cause 1: another tool's output imitated the result.** During a running call, text returned by a different tool can resemble that call's result, for instance a customer email worded like a refund approval. Claude may accept it as real. The distance between call and result that async tools allow raises the odds that prompt injection of this kind works, and the API has no way to stop it.

**Possible cause 2: the text came in a `user` message.** A message that your application relayed, or a log that a user pasted, can also be mistaken for the pending result. This can happen even if your application delivers results only in `tool_result` blocks.

**Possible cause 3: no fake text at all.** Claude continues working while a call runs, so it may simply reach the risky tool early.

**Fix.** One remedy covers all three: enforce the requirement in code. Reject the risky call until your own records show that the approval or check passed, and populate those records directly from the approver or checking system. Text from Claude or from a tool must never fill them. How Claude interprets a result or a pasted log shouldn't decide whether the step runs.

**Also reduce the confusion.** When relaying outside text, have your code state its origin, and don't send it as a `user` message by itself.